A product manager is deciding how many kinds of AI features a single consumer app can sensibly hold, and she looks for a company that has grouped several under one roof. WRTN, which serves South Korea and Japan and uses Claude, organizes its platform around three domains: companionship, entertainment and productivity.

WRTN is an aggregator, so it collects AI services and offers them together. According to Anthropic's case study, the three-domain approach lets WRTN cover a wide range of user needs, from personal AI assistants to creative writing tools and productivity enhancers. The case study adds that focusing on these core areas positions WRTN to benefit from growing demand for AI in daily life and work across Asian markets.